**Deletion protection in the Anthropic Terraform provider**

Deletion protection is a safeguard on some resources of the Anthropic Terraform provider, and it's on by default. While it's on, `terraform destroy` stops with an error and doesn't carry out the resource's usual destroy action, such as archiving or deleting it. Not every resource type has it. Each resource's arguments and attributes are listed on its reference page in the Terraform Registry, under the `anthropics/anthropic` provider.